# Running a script before Claude Code uses git

A team lead, Dana, wrote `check-git-policy.sh` to review how Claude Code uses version control. Hooked to all shell calls, it also starts up for `ls`, `npm install` and everything else.

A `PreToolUse` hook, which fires before a tool call, can be narrowed in two steps. The `matcher` selects the `Bash` tool, and the handler's `if` field, written in permission rule syntax, narrows that to commands matching `git *`:

```json
{
  "hooks": {
    "PreToolUse": [
      {
        "matcher": "Bash",
        "hooks": [
          {
            "type": "command",
            "if": "Bash(git *)",
            "command": "\"$CLAUDE_PROJECT_DIR\"/.claude/hooks/check-git-policy.sh"
          }
        ]
      }
    ]
  }
}
```

Dana should treat the filter as best-effort. Claude Code runs the hook without applying the pattern whenever it can't split the Bash input into subcommands, and an actual allow or deny belongs in the permission system rather than a hook.